**The `retrying in Ns · attempt x/y` countdown in Claude Code**

`retrying in Ns · attempt x/y` is the countdown that Claude Code's spinner displays, after an error label, while it retries a failed request. Two causes are named in the label immediately: a network that is down, and hitting your plan's usage limit. Most other errors start out labeled `API error`, and the specific reason appears from the third attempt. If the `CLAUDE_CODE_MAX_RETRIES` environment variable, which sets the number of retry attempts, allows fewer than three, the reason appears on the final attempt.